# Worked example: labeling tool calls by agent in Claude Code

A developer starts a Claude Code session with `--agent`, choosing an agent named `security-reviewer`. During the session, work is also handed to the `Explore` subagent. She wants each tool call logged with the agent that made it and the size of its model's context window, so she attaches this Python command hook to `PostToolUse`. A command hook reads its JSON input from stdin.

```python
import json, sys

data = json.load(sys.stdin)
name = data.get("agent_type")
ident = data.get("agent_id")
size = data.get("context_window", {}).get("context_window_size")
with open("/tmp/agents.log", "a") as log:
    log.write(f"{name} {ident} {data.get('model')} {size}\n")
```

**A call in the main session.** Because the session uses `--agent`, `agent_type` is present and reads `"security-reviewer"`.

**A call inside the subagent.** Here `agent_type` reads `"Explore"`. For subagents, the subagent's own type wins over the session's `--agent` value. The `agent_id` field adds a unique identifier for that subagent. The same field identifies an in-process teammate when a hook fires in one. The `model` value on this line is the subagent's model.

**The last column.** `context_window` is an object, and `context_window_size` inside it gives the model's context window in tokens, with values such as `200000` or `1000000`. She avoids treating the figure as the compaction threshold, since the auto-compact window can be smaller.

**Version check.** Both `model` and `context_window` need Claude Code v2.1.345 or later, where they appear on events such as `PreToolUse`, `PostToolUse`, `PermissionRequest`, `Stop` and `SubagentStop`. A colleague on an older version would see `None` in those two columns, which is why the script uses `.get()` throughout.